Two needs share one solution in a `BetaAbstractBrowserToolset20260801` subclass: wrapping each browser call in extra code, and sending all calls on to a remote browser. For the first, the override delegates with `super.execute(...)`; for the second, it omits the `super` call. Be careful about altering input at this stage, because the policies and `confirm` have already finished and will not inspect the modified value. The method to override is `execute(ctx, name, input)`, part of the beta browser toolset (`browser_toolset_20260801`) in the Anthropic TypeScript SDK.